**Q: I saw something called "Claude in Academy" in our org settings. What is it, and can every organization get it?**

Claude in Academy is an organization setting that decides whether the people in your organization can use Claude while they're learning in Claude Academy. It's available on Team and Enterprise plans.

Two kinds of organizations can't get it. One is an organization with a HIPAA-ready configuration. The other is an organization that runs Claude through its own cloud provider. If you're on Team or Enterprise and neither of those describes you, an Owner or Primary Owner of your organization controls whether the setting is on or off.